The SEC requires a contact string on automated requests, so the filing-reading agents of The Research Desk workshop app need one. They receive it in their instructions, where it is written when the desk is provisioned on Claude Managed Agents. The string does not count as a secret, and the app takes it from the variable `EDGAR_IDENTITY`.